**The Anthropic account team and self-hosted Claude Managed Agents**

Your Anthropic account team handles requests for access to self-hosted Claude Managed Agents, the form of Claude Managed Agents in which you run the server. Contact them to ask for it. If you belong to a Claude Console organization that has been granted access already, sign in to the Claude Console at https://platform.claude.com and switch to that organization.